An HTTP 400 status alone does not distinguish the specific failures of a work item metadata update, since `claude_code_key_creator_not_member`, `invalid_metadata` and `organization_on_hold` all use it. General HTTP errors are possible too. To tell the three specific cases apart when calling the Claude API's beta Update Work Item endpoint, a client reads the value of `error.details.error_code` in the response body.